**`connector_requires_setup`**

`connector_requires_setup` is an HTTP 400 error code in the beta Connectors API on the Claude Platform. It says that enabling the connector requires input that only claude.ai's settings can take, which means the connector cannot be enabled through this API. An owner who enables the connector in claude.ai approves the Connector Request by doing so. The error's `details` field is a `BetaConnectorRequiresSetupErrorDetails` object whose `error_code` is `"connector_requires_setup"`.